The instruction file for a sheet-music agent now has four paragraphs about transposing parts for B-flat instruments. Each was added after a test failure, and the agent, which runs on the Claude API, still lands some passages in the wrong key. Its author is drafting a fifth paragraph.

A round of `/claude-api hillclimb`, the loop that changes an app and rescores it against a fixed eval, is free to propose something other than prose. Whenever a worked example, a code snippet or a concrete helper script would guide the model better than more instructions, that is what should be written.

For transposition, the round's change could be a small script that shifts notes by a given interval, or one melody shown note by note before and after transposing. The next eval run shows whether the replacement helped.